**Just got back from a week off and Slack is a wall of unread messages. Can Claude help, or does IT need to set up integrations first?**

No integrations are needed for this one. Claude Tag, which is Claude in Slack, has a use case called "Catch up" that is meant for anyone. Mention `@Claude` and it summarizes a single thread, a whole channel, or what's waiting on you. It needs no connections, meaning no outside tools linked to the channel by an admin. The Claude app does have to be installed in your workspace and Claude Tag enabled for the channel. Like the other Claude Tag use cases, catching up can also be set to run on a schedule.